`QualityToString` is a private helper of the `QualityMonitor` example class in the Zoom plugin for Claude's Windows Meeting SDK service-quality guide. It takes a `ConnectionQuality` enum value and uses a switch statement to return a readable label: "Unknown", "Very Bad", "Bad", "Not Good", "Normal", "Good" or "Excellent". Its default case returns "Unknown".

```cpp
const char* QualityToString(ConnectionQuality q) {
    switch (q) {
        case Conn_Quality_Unknown:   return "Unknown";
        case Conn_Quality_Very_Bad:  return "Very Bad";
        case Conn_Quality_Bad:       return "Bad";
        case Conn_Quality_Not_Good:  return "Not Good";
        case Conn_Quality_Normal:    return "Normal";
        case Conn_Quality_Good:      return "Good";
        case Conn_Quality_Excellent: return "Excellent";
        default: return "Unknown";
    }
}
```